Suppose a developer runs two candidate prompts for a Claude API application through a test suite and one scores clearly higher. That gap says which prompt is better only if the suite itself works. A broken suite produces figures that appear decisive while pointing the wrong way, and the same risk applies to comparing models or configurations. The safeguard is an eval soundness check, done before the scores are trusted.